**Q: I've been treating `topContacts` in Common Room as the ranked list of the best people at an account. Does the account-research skill use it that way too?**

No, and it warns against doing so. According to the account-research skill in the Common Room plugin, the Organization property `topContacts` returns up to 5 names and titles with no scores, and it can still list people who have left the company. The skill gives it two jobs: a quick "who's there" view and a check for departures. The ranked contact list comes from a separate `commonroom_list_objects` call on Contact, sorted by a contact lead score where the workspace has one. That Contact query is also what answers "Who are the top contacts?"